Opening the verification URL in a browser at the office has told Lena nothing. The file appears, and the login for her analytics MCP server still fails. She wants a test that is closer to the real check.

For HTTP authentication with the official MCP Registry (in preview), she can request the file the same way the Registry does during `mcp-publisher login http`, with the same `Accept` header and user agent:

```bash
curl -sS -o - -w '\n%{http_code}\n' \
  -H 'Accept: text/plain' \
  -A 'mcp-registry/1.0' \
  https://example.com/.well-known/mcp-registry-auth
```

She replaces `example.com` with her domain and ideally runs it from a network other than her own. The output should show the proof record (`v=MCPv1; k=...; p=...`) and status `200`. A success from her own machine still does not establish that the Registry can reach the endpoint.